Priya runs a book club and has been shown several shirt designs. Two are close, but she wants the lettering larger on one and would like to keep both together until the group decides. She has never edited an image file.

The Merch Maker plugin for Claude handles this step in conversation. Its marketplace listing describes three actions once design options are ready: the user picks the ones they like, refines them in plain words, and saves them to a collection. So Priya chooses her two favourites, types the change she wants as an ordinary sentence, and saves the results to a collection. The listing says the plugin is meant for people who want branded merch without a design tool, which is Priya's case exactly.